**A green tile that can be wrong**

The wall dashboard at a restaurant-reservation service has a tile that turns red when the connected bucket reports trouble. Dev wired it to a single true-or-false field and wonders whether that is enough.

The field is `status.healthy` on an External Storage, the Admin API's record of a customer-owned bucket in Enterprise Frontier Safeguards (EFS, in beta) on Claude Platform. For the statuses `available` and `active`, it says whether the bucket passed its latest check. A value of `false` appears in the Claude Console as **Failed last check**.

Green is the weak signal here: `healthy` can stay `true` after the bucket stops working. Dev keeps the tile and adds a second one that tracks whether new objects are appearing under `slab/`, the folder where Sealed Safety Data arrives.